Two beta features, system-message tool changes and pinned MCP tool lists, help keep tool changes from failing the Claude Opus 5.6 prefix check, which confirms that `tools`, `system` and earlier messages are unchanged when a thinking block comes back. The first adds or removes tools in a system message; it needs the beta header for your platform and keeps prompt cache hits. The second matters to code that uses the MCP connector, where a change to a server's tools can fail the check if the list isn't pinned.